**Updates from a thread in another Slack channel**

A Slack conversation with Claude can depend on a thread in a different channel, one that Claude did nothing more than read. With the Claude Code 2.1.288 release on October 2, 2026, Claude started following such a related thread too, so news from it flowed to the dependent conversation. The improvement was listed under Claude Tag, which covers Claude in Slack.